The owner of a small café needs a new coffee grinder. She hopes that one Claude add-on can find today's price, take her card and place the order, and she expects to have to fill in a long form first.

The Paybooc plugin from the Claude marketplace does less than that, and asks for less. Its listing sets three limits: Paybooc does not sell products, it does not process payments, and it does not look up prices. Its job is to suggest Paybooc Shopping Rewards links to partner online stores, with each store's reward rate and a QR code for PC. She has to check the price and pay somewhere other than the plugin.

The input is small. In the listing's words, "A product name is all it needs." The name of the grinder is enough to begin.